`migrate.grantTo` is a setting in the Kubernetes server values file of self-hosted Claude Managed Agents, and `store.migrate_grant_to` in `compose.config.yaml` is its Docker Compose counterpart. Both name the database role that your servers use. They matter when migrations run under a separate database role, because the servers need privileges on new tables in order to start. Setting the value is a step in every upgrade of such a deployment.